**Editing a project folder without approving each change**

A technical writer is tired of confirming every small edit while Claude Code updates dozens of Markdown files. Auto mode suits her: in this permission mode, read-only actions and file edits in her working directory are auto-approved, and most other actions go to a classifier model instead of to her.

A few limits apply. Writes to protected paths are excluded from the auto-approval. If a write inside her working directory passes through a symlink that resolves to a location outside it, she is prompted. A read from a network path prompts her too.

Her session type also matters. In a session with server-side classifier review, file edits and read-only shell commands wait for that review, and they are blocked if the review flags them.